**Denying Bash also disables PowerShell**

`Denying Bash also turns off the PowerShell tool, so Claude has neither` is a Claude Code configuration warning about permissions. It describes a side effect: a deny on the Bash tool reaches the PowerShell tool too. Once Bash is denied, Claude cannot fall back on PowerShell, because both tools are unavailable.